**Labeled Word file in a chat, but the Compliance API shows no label**

*I thought every Word document uploaded to Claude would report its Purview label. One of ours is marked Confidential, yet the Compliance API gives me nothing. Bug?*

It may be expected. Some content gets to Claude purely as text, and the Compliance API has no Microsoft Purview sensitivity labels for it in file metadata, chat messages, or the Activity Feed. Examples include:

- text that comes from Claude connectors
- Word and PowerPoint files placed in a project on claude.ai
- Word and PowerPoint files in a chat where code execution is off

Check whether code execution was off in that chat. These are examples and not a complete list, so other text-only content can lack labels as well. Label reporting is in beta for Claude Enterprise organizations.